**Q: Our team learned the MCP extension rules from SEP-2133, including "every breaking change gets a new identifier." Is that still how it works?**

Not as SEP-2133 wrote it. SEP-3392 (Extension Lifecycle, created 2026-09-25, status Final) replaces four parts of SEP-2133 for Model Context Protocol extensions: the identifier rule and the steps for creation, iteration and promotion. Its own lifecycle takes their place. An extension begins as Experimental, may advance to Beta, and then becomes Stable or is promoted into the core specification. Experimental and Beta extensions may make breaking changes under one identifier, while a Stable extension changes only when a new core protocol revision is released. SEP-3392 does not alter how extensions are negotiated, and SEP-2133's requirement to validate extension data still applies.